Meeting the browser, extension, and plan prerequisites doesn't make Claude Code's browser automation supported in every environment. You can have a Chromium-based browser, the Claude in Chrome extension at version 1.0.36 or later, a direct Anthropic plan, and a `/login` sign-in, and still be in a setup where Chrome integration isn't supported. That is the case when running Claude Code on Windows Subsystem for Linux (WSL).